**Q: I'm new to building agents. What does the account-intelligence breakout in the Agent SDK workshop teach about system prompts?**

It shows that the system prompt determines how deeply an agent investigates. The breakout in Anthropic's Agent SDK workshop (anthropics/agent-sdk-workshop) compares two prompts on account A-2201, which has strong usage but a departing executive sponsor. A surface-level prompt says to "summarize health", so the agent summarizes: it typically gives a dashboard-style readout of the account record and rates the account strong. A dig-deeper prompt says to "check the playbooks", so the agent finds the rule in the `kb-churn-signals` playbook that sponsor departure trumps usage metrics, and it typically rates the account at-risk.